A wedding-catering planner uploads draft menus with a 60-day lifetime. When a couple cancels, the coordinator wants their menu gone today, and she also wants long-lapsed menus to stop cluttering the list.

One Files API call on the Claude API handles both: `DELETE /v1/files/{file_id}`, or in Python:

```python
client.files.delete(file_id)
```

On a live file, it removes the file ahead of its scheduled expiration. On an already expired file, it clears the metadata immediately instead of letting it linger for up to 30 days. Deletion can't be undone, so the app should ask for confirmation. The file becomes inaccessible through the API shortly after deletion, though it may persist in active Messages API calls and associated tool uses. Deleted files are handled in accordance with Anthropic's data retention policy.